Protected health information, abbreviated PHI, rules traffic out of one Amazon Bedrock beta offering. When traffic includes PHI, it must not be used with Enterprise Frontier Safeguards (EFS) on Bedrock. Does a signed Business Associate Agreement (BAA) with the cloud provider create an exception? It does not. An organization with such a BAA faces the same prohibition on PHI traffic as an organization without one.